**Claude ended its turn, and the late result fails**

On a message thread whose `tools` contains a server tool, delivering a late result for an async call after a response that ended the turn is expected to fail. A related failure covers both running results and late results: sending either one after a response in which a server tool call, an MCP connector call, or a run of Claude's code remains unfinished. For both cases, the Claude Messages API error to plan for is a 404 with the code `thread_not_found`.